**Q: We've used `disabled_features` in the Claude Office add-in for a while. What does `access_policies` give us beyond it, and how do people normally build one?**

`access_policies` is the IAM-shaped successor to `disabled_features`. It is a JSON array of allow and deny statements that gate add-in features. It covers everything `disabled_features` does and adds conditions, allowlists and per-statement attribution.

Building a policy usually involves fetching sensitivity label GUIDs from Purview, so the recommended route is the guided access-policies command in the claude-for-msft-365-install plugin. Once that command produces the array, you pass it as one more key when generating the add-in manifest.